**If my network drops silently in the middle of an answer, will Claude Code sit there forever waiting?**

Claude Code guards against that with four independent timers. They abort a streaming model response that has gone quiet, so a dead connection fails instead of hanging. Each one watches for a different kind of silence:

- **First-byte deadline**: no response headers arrive after the request is sent.
- **Event-level watchdog**: no response events parse.
- **Byte-level watchdog**: no bytes arrive on the wire, including SSE keep-alive pings.
- **Body idle timeout**: no bytes arrive, counting the wait for response headers.

Not all four cover each connection. The event-level watchdog runs on every provider, while the other three depend on which provider or gateway you connect through.